**With thinking on, the first content block in my C# Claude response isn't the answer. Is that a bug, and how do I tell the blocks apart?**

That order is expected: thinking blocks precede the `TextBlock` in the response's `Content`. To identify each block, use the `TryPick*` methods of the Anthropic C# SDK. A `ContentBlock` is a union of block types, and these methods narrow it to one variant through an `out` parameter:

```csharp
foreach (var block in response.Content)
{
    if (block.TryPickThinking(out ThinkingBlock? t))
    {
        Console.WriteLine($"[thinking] {t.Thinking}");
    }
    else if (block.TryPickText(out TextBlock? text))
    {
        Console.WriteLine(text.Text);
    }
}
```

`TryPickThinking` exposes the reasoning as `t.Thinking`, while `TryPickText` exposes the answer as `text.Text`. Checking the type this way avoids relying on a block's position.